**Seeing which memories a Bedrock memory store holds, in Go**

Enumerating the contents of a Bedrock memory store means requesting `GET /v1/memory_stores/{memory_store_id}/memories`, and the results arrive with cursor pagination. With anthropic-sdk-go, Anthropic's Go library, the page has the type `*pagination.PageCursor[anthropic.BetaManagedAgentsMemoryListItemUnion]`, so each item is a `BetaManagedAgentsMemoryListItemUnion` and not a `BetaManagedAgentsMemory`. The beta method that returns this page is `client.Beta.Bedrock.MemoryStores.Memories.List`, called with the store's ID and an `anthropic.BetaBedrockMemoryStoreMemoryListParams`.

```go
// params is an anthropic.BetaBedrockMemoryStoreMemoryListParams
page, err := client.Beta.Bedrock.MemoryStores.Memories.List(ctx, memoryStoreID, params)
```